Background re-checks are how a running Claude Desktop app notices that its bootstrap server, the organization's HTTPS endpoint for per-user configuration, now returns something different. One re-check that sees new values is not enough. The app acts on a changed response only once two re-checks in a row return the same values. In that comparison, a response that differs only in `expiresAt` counts as unchanged. The re-check interval is set by `configRecheckIntervalMinutes`, which defaults to 10 minutes.